Drafting a team policy, a staff engineer asks whether porters should always keep code that looks unreachable, or always remove it.

The run1-toml difference report in Anthropic's code-migration-kit-with-claude-code gave a split ruling for the TypeScript port of toml 0.10.2's `encoder.py`. Translation A, following the rulebook, kept two such pieces of code, and Translation B, the scratch baseline, removed both.

The `u`-prefix strip was genuinely dead and its removal harmless. The report called that row "both defensible" and described the rulebook's S0 rule, which forbids deletion, as too blunt there. The flatten loop in `TomlArraySeparatorEncoder` was different: it was a live subclass extension point, and removing it forecloses behavior that Python permits. That row was ruled "rulebook right". The distinction the engineer can borrow is between code that is provably dead and code that a subclass can still reach.